Someone looking for a real `CLAUDE.md` file with commentary can find such files in `claude-code/claude-md/` of anthropics/claude-code-playground, the Anthropic DevRel team's GitHub playground. If the need is a `settings.json` example for Claude Code, the place is `claude-code/settings/`, and for hook examples it is `claude-code/hooks/`. The team shares these as-is as its members' personal setups and does not present them as recommendations.